**Can the EFS verify role open the S3 Inventory reports, or any of the stored data?**

It can list the inventory prefixes and read their manifests, and its inventory access ends there. In the review-only Terraform copy of the Amazon S3 setup for Claude Platform's Enterprise Frontier Safeguards (EFS), `ListInventoryReports` allows `s3:ListBucket` on `inventory/*` and `safeguards-data/inventory/*`. `ReadInventoryManifests` allows `s3:GetObject` only on files named `manifest.json` and `manifest.checksum` under those two prefixes. Both are marked as calls Anthropic did not make when the file was written.

The verify policy grants no object access under `slab/`, `media/`, `transcripts/` or the review prefixes. Customers run only the file from the **Connect storage** dialog box, not the review copy.